**Q: The screenshot size limit for computer use is the same across Claude models, right? I was going to hardcode one value.**

No, it depends on the model. The quick-reference code in Anthropic's May 13, 2026 article "Best practices for computer and browser use with Claude" sets two constants, one for the longest side of the image and one for its total pixel count:

```python
# 1568 for 4.6 family, 2576 for Opus 4.7
MAX_LONG_EDGE = 1568

# 1.15MP for 4.6 family, 3.75MP for Opus 4.7
MAX_PIXELS = 1_150_000
```

For the Claude 4.6 family (Opus 4.6, Sonnet 4.6, Haiku 4.5), the limits are 1568 pixels on the long edge and 1.15 megapixels in total. Claude Opus 4.7 allows 2576 pixels and 3.75 megapixels. An image exceeding either limit gets downscaled internally by the API.